A language-learning app generates credential names by joining the team, service, region and a long description, and it sometimes submits an empty host list for services still being set up. The Claude Tag API (beta, Claude Enterprise organizations only) rejects these with `400` and no error code.

Three limits apply to a Claude Tag Bundle credential's name and scope. `display_name` holds up to 255 characters. `allowed_hosts`, the hosts that get the credential, takes 1–100 entries. `path_prefixes`, the paths that get it, takes at most 8 entries of up to 128 bytes each. A Python check before sending catches all three:

```python
def within_limits(display_name, allowed_hosts, path_prefixes):
    return (
        len(display_name) <= 255
        and 1 <= len(allowed_hosts) <= 100
        and len(path_prefixes) <= 8
        and all(len(p.encode()) <= 128 for p in path_prefixes)
    )
```

The prefix limit is in bytes, which is why the check encodes each prefix.